# Definitions as Files: How Claude Managed Agents Are Set Up

Claude Managed Agents is a hosted service in which Anthropic runs the agent loop. A developer supplies two reusable pieces: an agent (model, tools, skills and system prompt) and an environment (the sandbox where tools execute). Both are treated as version-controlled definitions. They are written as files and synced during setup with the `ant` CLI's `ant apply` command.

An agent is a Markdown file at `agents/<name>.md`. Its YAML frontmatter carries `name`, `model`, `tools`, `mcp_servers` and `skills`, and the Markdown body below the frontmatter is the system prompt. An environment is a YAML file at `environments/<name>.yaml`.

Syncing takes two commands:

```sh
ant apply --dry-run -v agents/<name>.md environments/<name>.yaml
ant apply agents/<name>.md environments/<name>.yaml
```

The first is a preview. It shows the complete plan, field by field, and leaves everything untouched. The second asks for confirmation and then creates the resources. After a later edit to either file, the same second command updates what it created.

The IDs of the created resources are recorded in `claude-lock.json`. Keep that file next to the definitions and commit it with them in a repository, because an `ant apply` run without it creates duplicates. The application should not read the lockfile at run time. Copy the needed IDs once into config or environment variables. Entries are keyed by the path the plan printed, as in `resources["./agents/<name>.md"].id`.

This flow needs `ant` 2.18.0 or newer, which `ant --version` confirms. On Claude Platform on AWS, setting `AWS_REGION` and `ANTHROPIC_AWS_WORKSPACE_ID` takes the place of `ant auth login`.